**How can a filtered message count exceed the unfiltered one?**

*In List User Activity (Claude Enterprise Analytics API), a user's chat `message_count` is larger when I filter by `project_id` than when I don't. A filter should only shrink things, surely?*

Not here. The project activity fix scheduled for November 24, 2026 makes results filtered by `project_id` count most project messages that had been missed. `message_count` and `distinct_conversation_count` can be higher, `last_activity_date` can be later, and more users can appear. Without the filter, some of those same messages are counted elsewhere, in `chat_cowork_unified_metrics.sessions.message_count`, which is why the unfiltered chat figure can be the smaller one. The fix applies to data for November 20, 2026 (UTC) and later.